# Questions and answers: what Claude Code does when an override is unset

Some Claude Code environment variables exist only to replace a built-in choice. Knowing the unset behavior shows whether the variable is needed.

**Which ripgrep does Claude Code run?**
Claude Code includes its own `rg`, the ripgrep search program. To have it use the `rg` installed on the system instead, set `USE_BUILTIN_RIPGREP` to `0`:

```bash
export USE_BUILTIN_RIPGREP="0"
claude
```

**How much skill metadata does the Skill tool see?**
A character budget limits it. That budget is dynamic, at 1% of the context window, and falls back to 8,000 characters. `SLASH_COMMAND_TOOL_CHAR_BUDGET` overrides it.

**Why does a variable about skills mention slash commands?**
The name is a legacy one. Claude Code keeps `SLASH_COMMAND_TOOL_CHAR_BUDGET` under that spelling for backwards compatibility, and what it sizes is skill metadata.

**On Google Cloud's Agent Platform, which region override applies to Claude Opus 5.6 if none is set for it?**
With `VERTEX_REGION_CLAUDE_5_6_OPUS` unset, the value of `VERTEX_REGION_CLAUDE_5_5_OPUS` applies. Claude Sonnet 5.6 mirrors this: leaving `VERTEX_REGION_CLAUDE_5_6_SONNET` unset lets `VERTEX_REGION_CLAUDE_5_5_SONNET` apply. Claude Code added both 5.6 variables in v2.1.354.

**Does that inheritance always hold?**
No. When the 5.5 variable is global and `CLOUD_ML_REGION` is also set, the 5.5 value does not carry over to the 5.6 model. Both conditions have to be true for the exception. Setting the 5.6 variable directly overrides the region for that model without relying on the fallback.